A marketing agency's operations head likes that staff write useful instructions for Claude and wants the good ones available company-wide. She currently collects them by email and checks each one, and she does not want untested work appearing for everybody.

The Publishing setting controls whether users can put their work in the org library. It lives in Claude's Organization settings > Plugins & skills (Policy tab) and takes three values:

- **"Off":** users cannot publish to the org library at all.
- **"Requires review":** a submission is published once it is approved by an owner, or by anyone whose role has Libraries set to "Can manage".
- **"Open":** users publish freely.

"Requires review" matches her need. To share the reviewing load, she relies on colleagues whose role has Libraries set to "Can manage", since they can approve submissions too.